Where do you look when a subagent carried on working but one of its tool calls seems never to have run? In Claude Managed Agents (beta), check that subagent's thread stream, `/v1/sessions/{session_id}/threads/{thread_id}/stream`. If the server refused the call, the event and its error tool result are visible there and nowhere on the primary thread (the session-level stream), and the subagent continues to run afterward. This is the behavior for a call that the server denies under the `auto` permission policy.